Owen manages the on-call rotation for a gaming studio's servers. His newest engineers dread night pages because an alert tells them something broke and nothing more, and they spend the first stretch deciding where to look.

The Bronto connector lets Claude attach an investigation playbook to a monitor, and the playbook runs when that monitor fires. Bronto's listing in the Claude marketplace gives the purpose: "so on-call starts from a diagnosis rather than a blank page." Owen can have a senior engineer work through a known failure with Claude, turn the query into a monitor, and ask Claude to attach a playbook for it. The monitor is created muted, as all of the connector's monitors are, and pages no one until it has been reviewed in Bronto.